If one variant's response always appears first in a pairwise eval of a Claude API application, the judging model's verdict may reflect the slot as well as the content. Shuffling which response is A and which is B on a per-case basis counters the effect. So does judging each pair in both orders and taking the average. Both methods address what is known as position bias in an LLM judge.